**Failed re-fetch of a bootstrap response**

A failed re-fetch happens when Claude Desktop tries to refresh its configuration from the organization's bootstrap server, the HTTPS endpoint that returns per-user settings as JSON, and gets no usable result. The app keeps the last good response from the current session and retries. It enters the degraded state only when there has never been a usable response in that session.